`roles` on RBAC (role-based access control) groups and `name` on RBAC roles are gone from responses on Anthropic API version `2026-10-21`, without any error. These endpoints serve Claude Enterprise organizations and sit under `client.beta.organization` as `.rbac_groups` and `.rbac_roles`. When a group is created, listed, retrieved or updated, its roles appear in `role_ids`. When roles are listed or retrieved, each role's name appears in `display_name`.